**Auto mode and MCP browser or simulator actions**

Auto mode in Claude Code was tightened in version 2.1.340, released on December 8, 2026. It began to block browser and simulator actions from MCP (Model Context Protocol) servers, such as Playwright clicks, whenever its safety check flags them. The block applies even if a rule allows the action, so an allow rule does not override a flag from the safety check for these actions.